**Q: Zoom Video SDK, Flutter. Media state is stuck. Causes?**

The Video SDK Flutter 5-Minute Preflight Runbook, part of the partner-built Zoom plugin in anthropics/knowledge-work-plugins, covers this symptom in its fast decision tree. It points to two kinds of cause: a listener binding or order issue, or a permission or device problem.

For the listener side, compare your code with the runbook's lifecycle order, in which event listeners are registered in step one, together with initializing the SDK client/context, before the token fetch and the join. For the other branch, check permissions and the devices involved. The runbook separately advises treating device-change events as first-class state transitions.